**Same science, different entry points**

Two rules in the science reference of the `k12-lesson-differentiation` skill (anthropics/k12-teacher-skills) define what may and may not change between the Below, At and Above tiers of a lesson.

Rule R2, Three-dimensional scope preservation, fixes what stays constant. Each tier addresses the original Performance Expectation (PE), and every SEP, CCC and DCI element appears in all tiers, hard cases included. For states other than Texas, the three NGSS dimensions are non-negotiable. The SEP is the foregrounded practice: if a lesson foregrounds "Constructing Explanations," every tier constructs an explanation. The CCC is the crosscutting concept lens, applied in each tier. The DCI is the disciplinary core idea, which remains the content target for everyone.

It follows, in the reference's terms, that cutting cognitive scope for below-level students is not differentiation. Removing a dimension, replacing investigation with a reading and simplifying the phenomenon all fall in that category. Engagement also has to survive at the Below tier, which must not be handed a structured worksheet while At and Above students carry out open-ended investigations. All tiers investigate one phenomenon "with different supports, not different tasks."

Rule R3 supplies what varies: the entry point into the Observation → Representation → Explanation progression. Its purpose is to route below-level students up to grade-level explanation rather than around it. The explanation takes the form of a CER, in which students state a claim, give evidence and say why the evidence supports it.

| Tier | Entry point |
|---|---|
| Below | Observation → Representation (structured, with supports), then Explanation with a scaffolded CER frame |
| At | Representation → Explanation (standard CER) |
| Above | Explanation → Extension (generalization, counter-phenomenon, quantification, engineering application) |